For a children's museum app, designer Anouk has created "Sam", a friendly guide who answers young visitors' questions about the exhibits. The replies come from Anthropic's API. Her draft presents Sam as a member of staff, on the theory that kids will open up more if they believe a real person is typing.

That draft has to change. The disclosure requirement in Anthropic's guidelines for organizations serving minors says organizations must tell their users that they are interacting with an AI system rather than a human. This is worded as a "must". The museum needs to make clear to the children using the app that Sam is an AI system, for instance in the guide's introduction. Disclosure is one of three safeguard areas, along with additional technical measures and regulatory compliance, and Anthropic periodically audits organizations for compliance with these safeguards.